**Which revisions to avoid after an MCP tunnel token replacement**

Earlier revisions of a Kubernetes install of a Claude Enterprise MCP tunnel can still point at the Secret that held the previous connect token. Before revocation, setting the old name again is the fallback if new pods don't become Ready. After the Owner revokes that token, the option is gone: avoid rolling back to a revision whose `tunnel.connectTokenSecret` names an old Secret. This holds whether you deploy with Helm, Argo CD or `kubectl apply`.